**`/tasks`, `/install-github-app` and `/mcp` with background work in Claude Code 2.1.208**

The `/tasks` command in Claude Code lists background agents. Starting with version 2.1.208, released July 14, 2026, a completed background agent stayed in that list until cleanup, where earlier it had vanished the moment it finished. That version also changed two other commands: `/install-github-app` and the `/mcp` settings menu no longer opened in background sessions.